Lucía, a cloud administrator, is puzzled. She knows a Workspace still has External Storage attached, yet Terraform does not report that storage as the destination for the data Anthropic's safeguards systems retain. She is reading the `anthropic_beta_workspaces` data source of the Anthropic Terraform provider, which is in public beta, with `efs-2026-10-01` in `betas` so that `inference_data_privacy` is read. Under `safeguards_storage`, the Workspace shows `none` rather than `external` or `internal`.

The two observations are compatible. `none` means that the organization's zero data retention applies to the Workspace, even if External Storage is still attached. An attached storage therefore doesn't imply that `safeguards_storage` will be `external`. If the setting was altered recently, Lucía should also allow that the change may not have taken effect yet.